Proof that a Claude Enterprise MCP tunnel stack really routes through your network's HTTP forward proxy has to come from the tunnel client. A working connection doesn't settle it, since a client that lacks the proxy's address reaches Anthropic directly. What settles it is a report of the client's route to Anthropic, and the command that prints one is `doctor`. A Helm install runs it inside each pod, with the pod's name in place of `<pod>`:

```bash
kubectl -n mcp-tunnel exec <pod> -c tunnel-client -- \
  /tunnel-client doctor --config /etc/tunnel-client/config/tunnel-client-config.yaml
```